Safety Case handling under Enterprise Frontier Safeguards (EFS) belongs to the customer whenever that customer holds the bucket. Anthropic doesn't notify them of a case, and the company serving them through Claude Platform can't submit an answer on their behalf. The customer configures alerts for new files and replies with a response file. On Google Cloud Storage, that reply is made in the customer's own folders.